HackerOne is the platform on which Anthropic manages its security program, according to the SECURITY.md file in the anthropics/claude-code GitHub repository. That file is the security policy for Claude Code, Anthropic's agentic coding tool for the terminal. It asks that any validated vulnerability in Claude Code be reported through the HackerOne submission form, which is at https://hackerone.com/4f1f16ba-10d3-4d09-9ecc-c721aad90f24/embedded_submissions/new.